Kenji keeps his research group's notes in a database and wants an assistant that fetches them by tag before answering. He needs to tell the assistant who it is and what lookup it may request.

In Claude Managed Agents, `client.beta.agents.create` in the Anthropic Python SDK's beta surface takes `name`, `model`, `system` and `tools`, plus an optional `metadata` dict. The lookup becomes a custom tool, which Kenji's own process executes when the agent calls it. A custom tool has `type`, `name`, `description` and `input_schema`. The empty `required` list makes `tag` optional, and `MODEL` holds the model ID.

```python
agent = client.beta.agents.create(
    name="cookbook-mongodb-notes",
    model=MODEL,
    system="You answer questions about the user's notes. Use the find_notes tool before answering.",
    tools=[{
        "type": "custom",
        "name": "find_notes",
        "description": "Return stored notes, optionally filtered by tag (e.g. 'todo', 'idea').",
        "input_schema": {
            "type": "object",
            "properties": {"tag": {"type": "string", "description": "optional tag filter"}},
            "required": [],
        },
    }],
)
```